Hana, an Owner of a Claude organization at a nonprofit, has been asked to trim spending on automated pull request feedback across forty repositories. She doesn't want to edit each one by hand.

The organization's default review level in Claude Code Review changes them together. The review level (Quick, Standard, or Deep) sets how thorough each review is, and Quick has the lowest cost. Hana opens **Organization settings > Claude Ship** on claude.ai, selects a level under **Review level**, and confirms with **Change level**.

Two limits apply. Every repository uses the new default unless it has been given its own level, so a repository that someone set to Deep individually keeps that level. The new level also applies only to reviews that start after the change, so a review already running when Hana clicks **Change level** isn't affected.